**`managed_settings.rbac_group_default` (Anthropic Python SDK, beta)**

`client.beta.organization.claude_code.managed_settings.rbac_group_default` holds the RBAC (role-based access control) group default for Claude Code managed settings. `retrieve()` reads it with GET /v1/organizations/claude_code/managed_settings/rbac_group_default, and `update(**params)` changes it with POST on the same path. A group ID is not passed to either method. Both return `BetaClaudeCodeRBACGroupDefaultManagedSettings`.

```python
client.beta.organization.claude_code.managed_settings.rbac_group_default.retrieve()
client.beta.organization.claude_code.managed_settings.rbac_group_default.update(**params)
```